Requests from the Go Model Context Protocol (MCP) weather server go to the National Weather Service at `https://api.weather.gov` and identify themselves as `weather-app/1.0`. Those values are fixed as constants near the top of `main.go`:

```go
const (
	NWSAPIBase = "https://api.weather.gov"
	UserAgent  = "weather-app/1.0"
)
```

Above them sit the `package main` line and an import block listing `cmp`, `context`, `encoding/json`, `fmt`, `io`, `log`, `net/http`, `strings` and the MCP Go SDK, `github.com/modelcontextprotocol/go-sdk/mcp`.